**Can I upload a string as a named file without writing it to disk?**

*My Go app has the content in memory, and I want to choose both the name and the content type for the Claude API upload.*

Yes. The Anthropic Go SDK has a helper, `anthropic.File()`, whose arguments are a reader, a file name and a content type, in that order. It accepts a reader over a string as well as a file opened with `os.Open()`. Put the result in the `File` field when you call `client.Files.Upload()`:

```go
fileMetadata, err := client.Files.Upload(context.TODO(), anthropic.FileUploadParams{
	File: anthropic.File(strings.NewReader("my file contents"), "custom-name.json", "application/json"),
})
if err != nil {
	panic(err)
}
fmt.Println(fileMetadata.ID)
```

After a successful upload, `fileMetadata.ID` holds the file's ID.